All that a board-game publisher's rulebook helper must do is count words with shell commands and fix typos in text files. It sends some jobs to Claude Haiku 4.5 and others to Claude Opus 5.6, and the developer wants one sandbox setting that acts alike on both.

`code_execution_20250825` meets that need. It is the first of the three current versions of the Claude API's code execution tool, the one the later two build on. It supplies Bash commands and file operations and behaves the same way on every supported model.

```python
tools=[{"type": "code_execution_20250825", "name": "code_execution"}]
```

The helper would need `code_execution_20260120` or later only for programmatic tool calling (sandbox code calling the request's other tools) or REPL state persistence, and neither works on Claude Haiku 4.5. When adopting a new model, recheck versions, since older tool versions aren't guaranteed to stay compatible.